A list comprehension over `enumerate(questions)` builds a cached, many-question batch for the Claude Message Batches API in Python. Each pass creates one `Request` with an indexed `custom_id` and one question as the user message. The system prompt `shared_system`, which carries the large document marked for prompt caching, stays identical.

```python
shared_system = [
    {"type": "text", "text": "You are a literary analyst."},
    {"type": "text", "text": large_document_text,
     "cache_control": {"type": "ephemeral"}}
]

message_batch = client.messages.batches.create(
    requests=[
        Request(
            custom_id=f"analysis-{i}",
            params=MessageCreateParamsNonStreaming(
                model="claude-opus-5-6",
                max_tokens=16000,
                system=shared_system,
                messages=[{"role": "user", "content": question}]
            )
        )
        for i, question in enumerate(questions)
    ]
)
```